A notice appears in a Claude app saying the model has changed, and the reply carries the name of a model other than the Fable 5, Fable 5.1, or Fable 5.2 model the user picked. Fable's safeguards blocked the request, and Claude ran it again on a different Claude model without leaving the conversation. App users need no setup for this, since it turns on when they first choose a Fable model, whereas API developers have to configure it themselves. The feature is called automatic model switching.